**Deciding whether to accept a new SSH fingerprint in Claude Desktop**

Something could be intercepting an SSH connection, so an unverified or mismatched fingerprint means you should not connect. Look at which machine Claude Desktop's dialog or the `ssh` message names, since it may be a jump host, and obtain that machine's own fingerprint. Accept only on a match: `yes` in a terminal, or **Trust new key** or **Trust and connect** in Desktop. The fingerprint you are comparing belongs to the host key, the proof of which machine is on the other end.